An invoice-processing service on the Claude API uses `tool_choice` to make Claude call its extraction tool. Long invoices sometimes pause midway, and the developer worries that every continuation will be pushed into one more call. He is considering code to strip out forced duplicates.

With Resumable Messages enabled (beta, header `resumption-2026-10-08`), forced tool use is scoped to the turn, which can span several requests. `tool_choice` covers that whole turn, so the model that paused isn't compelled to make another call on resuming.

His code should gather calls across the turn, since the final response might hold no `tool_use` block. When `stop_reason` is `tool_use`, it runs the calls from all responses of the turn, apart from skipped calls, and returns one `tool_result` for each in a new `user` message.